# Briefing: what the teacher-facing documents contain

Anthropic's `k12-lesson-plan-creation` skill, published in anthropics/k12-teacher-skills, defines each lesson package in a file named `lesson.json`. Two documents in that file are addressed to the teacher and are included at minimum.

The `lesson_plan` is organized by the subject file's section structure. The `observation_template` gathers how-to-use guidance, look-fors, misconceptions, a `fill_table` for notes on students, and the exit-ticket sort. Student pages are conditional by contrast: `student_materials` exists only when students hold a printed page. An oral or K-2 phonics lesson may skip it, and a source-heavy lesson may add a `source_packet` as well.

Both teacher documents are assembled from the schema's block types: `from_shared`, `paragraph`, `labeled`, `callout`, `h2`/`h3`, `list`, `phase_header`, `cards`, `table`/`data_table`, `fill_table`, `number_line`, `source_card`, `answer_box`, `page_break`, `group` and `columns`. Callouts come in four kinds, namely `special`, `student-task`, `teacher-note` and `student-note`.

Tasks shared with student pages are often stored as faceted objects, with separate `teacher`, `student` and `stimulus` parts. On a teacher page such a task shows its `stimulus` blocks, followed by the teacher's script in plain text, followed by a single "Students see" line giving the student prompt. A script of more than two moves is best written as a list of strings, which prints one move per line. The script refers to the student text instead of repeating it.

Style limits cover every text field. The skill asks for tight writing and forbids emoji in the JSON content, although what a canvas page adds around that content is left to the canvas. The content rules in `references/output.md` apply in full, and its brevity rules are treated as hard requirements.